**`clock.advance` vs `clock.set` in a Claude Code mod test: what's the difference?**

Both are methods of the mock clock that `mock.clock(on)` from `claude-code/testing` returns, and both move time forward. `advance` takes an amount: `await clock.advance(1000)` moves the time forward by 1000 milliseconds and runs each timer that comes due. `set` takes a destination: `await clock.set(5000)` moves the time forward to 5000, as `advance` would.

```typescript
const clock = mock.clock(on) // starts at 0
await clock.advance(1000)    // the time is now 1000
await clock.set(5000)        // the time is now 5000
```

Each `advance` resolves after the timers that came due have run. An `expect` on the next line therefore sees their effect, such as a toast that the mod showed from a timer.